`ttl`, set to `"1h"` inside a `cache_control` definition, requests the 1-hour duration for Claude's prompt cache in place of the 5-minute default. The `type` stays `"ephemeral"`:

```json
"cache_control": {
  "type": "ephemeral",
  "ttl": "1h"
}
```

Prompt caching lets the API resume from a stored prompt prefix, and this extended duration keeps the prefix available longer at additional cost. Any platform that supports prompt caching also supports the 1-hour setting.